An IT administrator named Devon receives a screenshot from a new analyst. The analyst linked their Claude account, sent Claude a direct message in Slack, and got back: "Your Claude account is connected, but it doesn't have access in this organization yet."

In Claude Tag, this reply means the user has no qualifying seat, and one-to-one DMs require one because they run on the user's own claude.ai account. Qualifying means a seat that includes Claude Code or, on the Enterprise plan, Cowork access on a **Standard** seat or a usage-based **Chat** seat.

Devon opens the **Members** page at `claude.ai/admin-settings/members` and assigns the analyst such a seat. The analyst then mentions Claude in the same DM thread, and Claude picks the request back up. A normal reply in place of the message confirms the fix.